Claude sometimes requests sign-in approval even for a website where you permitted it to sign in without asking. Possible reasons include a new device, a site whose sign-in spans multiple pages, a message that leaves the site unnamed, or no recent sign-in to Claude. These exceptions apply to saved logins set to "Always allow," a mode that requires signing in to Claude again to confirm your identity when you save. The feature is in beta and gradually reaching Pro, Max, and Ultra plans in the US.